Three conditions get progress lines out of Claude's reasoning on the Messages API: the response is streamed, the beta header is sent, and the `display` setting inside `thinking` asks for them. This Python SDK call to Claude Sonnet 5.6 meets all three:

```python
client = anthropic.Anthropic()

with client.beta.messages.stream(
    model="claude-sonnet-5-6",
    max_tokens=16000,
    thinking={"type": "adaptive", "display": "titles"},
    betas=["thinking-display-titles-2026-12-01"],
    messages=[{"role": "user", "content": "Outline a test plan for a billing service."}],
) as stream:
    for event in stream:
        match event.type:
            case "thinking":
                print(event.thinking, end="", flush=True)
            case "text":
                print(event.text, end="", flush=True)
```

Dropping the beta causes a 400 error, and dropping streaming makes the API fall back to `"omitted"`. The lines that arrive are thinking titles, a beta feature.